An office manager has shown his team how to open Claude and type a request, yet he notices that people still can't tell when to use it or whether to rely on an answer. They know the mechanics, and what they lack has a name: AI Fluency.

AI Fluency is the ability to collaborate effectively with AI tools. It goes beyond knowing which buttons to click and means developing the judgment to use AI well across different situations. The 4D Framework for AI Fluency breaks it into four core competencies: Delegation, Description, Discernment and Diligence.

For training, he can point the team to the free AI Fluency course, which explores all four competencies in depth with practical exercises and real-world applications.